Denominator shifting, in the pitfall catalog of the `/validate-data` skill from Anthropic's knowledge-work-plugins data plugin, means that the denominator changes between periods and the rates become incomparable. The skill offers two examples: a conversion rate improves because the way "eligible" users are counted was changed, and a churn rate moves because the definition of "active" was updated. Its prevention is to use consistent definitions across all compared periods and to note any definition changes.